**A required check that no longer holds anything back**

Sana reviews pull requests for a small mobile app. Its repository never had review rules of its own and relied on the company's. One morning a required check shows a neutral result and GitHub treats it as satisfied, although nobody has approved the change.

An administrator had turned off the **Organization policy** switch for Claude Approvals. While that switch is off, a **Claude Approvals** check that's required on the default branch normally ends neutral in a repository that has no policy file, and GitHub counts neutral as passing. Requiring the check therefore enforces nothing in Sana's repository.

To have rules again, her team can save a policy file as `.claude/approvals.yml` in the repository's root and merge it into the default branch, or the organization policy can be turned back on under **Organization settings > Claude Ship**.